**Q: Scroll input fields for Claude's computer toolset?**

`ComputerScrollInput`, the input of the `scroll` action in the Claude Messages API, has four fields. `scroll_amount` is a number of "clicks" of the scroll wheel. `scroll_direction` is a `ComputerScrollDirection`, which accepts `"up"`, `"down"`, `"left"` or `"right"`. The remaining two, `coordinate` and `text`, are optional and may also be null. `coordinate` is the (x, y) pixel point at which to scroll, and `text` is a key combination held down during the action.

An input that scrolls five wheel clicks to the right at a given point looks like this:

```json
{
  "scroll_amount": 5,
  "scroll_direction": "right",
  "coordinate": [400, 300]
}
```